**Is there a ready-made design prompt for Claude, and where do I put it?**

Yes. The Claude Cookbook's October 2025 guide on frontend aesthetics provides one, stored in a Python variable named `DISTILLED_AESTHETICS_PROMPT` and wrapped in `<frontend_aesthetics>` tags. You append it either to your system prompt or to your CLAUDE.md file. It addresses four design areas: typography, color and theme, motion, and backgrounds. An abridged version, with most of the text cut, looks like this:

```python
DISTILLED_AESTHETICS_PROMPT = """
<frontend_aesthetics>
...
Typography: Choose fonts that are beautiful, unique, and interesting. ...
Color & Theme: Commit to a cohesive aesthetic. ...
Motion: Use animations for effects and micro-interactions. ...
Backgrounds: Create atmosphere and depth rather than defaulting to solid colors. ...
</frontend_aesthetics>
"""
```

Appending means it goes after the instructions you already have, so your own system prompt stays in place.